**Q: I assumed the Cardputer Buddy bundle was only the app that talks to Claude Desktop. Is there nothing else in it?**

There is more. The Cardputer Buddy app bundle, described by the cardputer-buddy skill in Anthropic's cwc-makers plugin, puts three MicroPython apps in the Cardputer-Adv's `/flash/apps/` directory:

```
└── apps/
    ├── claude_buddy.py  BLE client → Claude Desktop's Hardware Buddy
    ├── hello_cardputer.py
    └── snake.py
```

The one you have in mind is `claude_buddy.py`, a BLE (Bluetooth Low Energy) client for Claude Desktop's Hardware Buddy. Next to it sit `hello_cardputer.py`, the Hello app, and `snake.py`, the Snake app. The skill points to `hello_cardputer.py` as the smallest example of keyboard polling, font and exit conventions for anyone writing a new app.